**Which hosts can Claude's code sandbox reach once network access is on? I need exact domains.**

When network access is enabled for code execution and file creation, Claude can access these approved domains:

- Anthropic services: api.anthropic.com, statsig.anthropic.com
- GitHub: github.com
- NPM: registry.npmjs.org, npmjs.com, npmjs.org
- Python: pypi.org, files.pythonhosted.org, pythonhosted.org
- Rust: crates.io, index.crates.io, static.crates.io
- Ubuntu: archive.ubuntu.com, security.ubuntu.com
- Yarn: yarnpkg.com, registry.yarnpkg.com

Team and Enterprise owners who need more can add specific domains individually in Organization settings > Capabilities. They can also choose "All domains," which gives full internet access except for Anthropic's legal blocklist and is the riskiest option.